A history teaching assistant has been asking Claude for slide text and then rebuilding every slide by hand in Canva, box by box. He likes designing in Canva but not the retyping.

The Canva connector removes that step. A connector links Claude.ai to an outside tool, and once Canva is connected, Claude can generate complete slide decks that he opens and edits directly in Canva. He connects Canva, uploads his paper on postwar housing, and asks for a Canva slide deck with clean visuals, data charts and transitions. When the deck arrives, he opens it in Canva to adjust the design, emphasize key points and add his own visual style. Because Claude can make formatting errors, his prompt also asks Claude to verify that no text or elements overlap.